**Why older Claude Desktop versions lost all hosts after an allowlist change**

After Aisha rewrote her company's host allowlist, several laptops that had missed updates could reach nothing. Her new list held only object entries and `$packageManagers`.

Both forms arrived in `allowedEgressHosts` with Claude Desktop v20.3155.1 (2026-12-24). An object entry has a `host` plus a `surfaces` or `tools` limit, and `$packageManagers` stands for GitHub and common package sites. Older versions skip both, so a list of these alone lets them reach no host. Updating those laptops lets them read the entries.

The result differs if the list comes from claude.ai's admin settings: it then counts as unset for those older versions, and for Claude Code in a terminal.

There is also a gateway trap. In a Claude apps gateway's `gateway.yaml`, using these entries under the older name `coworkEgressAllowedHosts` stops the gateway from starting.